Outbound TCP 443 to the required hostnames, plus DNS, is the traffic that a firewall must permit for an MCP tunnel in Claude Enterprise. Two further tasks apply only to some organizations. Those that use an IP allowlist have an Owner enter the egress address, which is either the deployment's own or that of its forward proxy. Those whose network has a forward proxy complete the forward proxy setup before deploying; an install that already has it, or one following Add a host, skips that work.